**Q: I have `sandbox.autoAllowBashIfSandboxed` turned on, so sandboxed shell commands should sail through in Claude Code's auto mode, right? Lately I'm getting prompts for them.**

That belief is out of date. Claude Code 2.1.345, from December 10, 2026, changed auto mode to check sandboxed Bash commands like any other command. Two things followed. First, `sandbox.autoAllowBashIfSandboxed` no longer approves those commands in auto mode. Second, an ask rule (a permission rule that makes Claude Code prompt you) covering all of `Bash` now asks for sandboxed commands too. If you're seeing prompts, check whether your permissions include an ask rule on the whole `Bash` tool, because in auto mode running in the sandbox no longer exempts a command from it.